**Changing a domain entry that the Claude Tag API won't modify**

Some of a Bundle's domain entries, which allow or block hosts, are read-only. For those, claude.ai is the place to make an edit or remove the entry, and your Anthropic account team is the next contact when the entry isn't shown there. Attempting an update or deletion through the Claude Tag API (beta, Claude Enterprise organizations only) produces a `400` response saying "the Bundle Domain is read-only". Its error code is `domain_read_only`.